The Anthropic C# SDK installs with `dotnet add package Anthropic` and exposes the `Anthropic` and `Anthropic.Models.Messages` namespaces. An `AnthropicClient` sends Messages API requests through the awaited `Messages.Create` method, which takes `Model`, `MaxTokens` and `Messages`. In this example, `Model.ClaudeOpus5_6` selects Claude Opus 5.6 and `UserMessageParam` carries the user's text:

```csharp
using Anthropic;
using Anthropic.Models.Messages;

var client = new AnthropicClient();
var message = await client.Messages.Create(new()
{
    Model = Model.ClaudeOpus5_6,
    MaxTokens = 1024,
    Messages = [new UserMessageParam { Content = "Hello, Claude" }]
});
Console.WriteLine(message);
```